**Q: I like to look over the tool list before I add anything to Claude. Which LZ Virtual Mail tools retrieve the mail items themselves?**

LZ Virtual Mail, the Claude Marketplace listing for LegalZoom Virtual Mail's digitized postal mail, includes these tools for retrieving mail items:

- `list_mail_items`
- `get_mail_item`
- `get_mail_item_text`
- `get_mail_item_pdf_url`
- `get_mail_item_envelope_image_url`
- `get_mail_item_history`

Going by their names, they cover a list of items, a single item, its text, a URL for its PDF, a URL for its envelope image and its history. Using them requires a LegalZoom Virtual Mail account, and some features depend on your account, plan, verification status and the actions available for each item.